A junior account manager at an advertising agency, Tomás, hesitates each time he wants help from Claude. He can't decide whether to message it one to one, ask in the room that the whole company reads, or ask in the small closed room that his account team uses.

The opening part of Claude Academy's "Introduction to Claude Tag" course deals with this choice. It is called "Get started with Claude Tag" and has five lessons, in this order:

1. "Tag Claude to see what you can do"
2. "Claude in a DM" (a direct message)
3. "Claude in a public channel"
4. "Claude in a private channel"
5. "Pick the right place for the work"

Tomás can take the three middle lessons to see Claude Tag in each setting. The fifth lesson then addresses his actual question, which is where a given piece of work belongs.